**Why would I stream when nobody is watching the output?**

*I run a background job that asks Claude for very long reports. I thought streaming was only for chat UIs, so I use `client.messages.create()`. A colleague says I need to stream. Won't that mean rewriting all my response handling?*

Your colleague is right about long outputs: for Messages API requests with large `max_tokens` values, the Anthropic SDK requires streaming to avoid HTTP timeouts. Streaming is more than a display feature.

Your response handling can stay as it is, though. The Anthropic SDKs can stream internally and return the complete `Message` object, identical to what `client.messages.create()` returns. In Python, you open the request with `client.messages.stream()` and call `stream.get_final_message()`. You never process individual events, and downstream code receives the same kind of object as before.